A language-practice chatbot sends Claude one request per turn, so a twenty-turn chat shows up in Felipe's tracing backend as twenty unrelated entries. He wants to pull up a whole chat at once.

The `conversation_id` setting in the Anthropic Python SDK's `open_telemetry` option does this. Its value lands in the `gen_ai.conversation.id` attribute of each OpenTelemetry span, the timed record that the SDK emits per request. Felipe gives every request in one multi-turn conversation the same ID, and the backend can group on that attribute:

```python
conversation = client.with_options(
    open_telemetry={**client.open_telemetry, "conversation_id": "conv_sky_0001"}
)
```

He sends each turn through `conversation.messages.create(...)`. The spread keeps the client's other tracing settings, since `with_options()` replaces the whole option. The ID is exported even in `metadata_only` mode, which omits prompts and responses, so it must not contain user data. SDK tracing is in beta, and attribute names can change between versions.